Priya runs a Kubernetes cluster and wants every Claude Managed Agents (CMA) session to execute in a pod of its own. Her first attempt is a shell loop that pulls jobs from the queue and marks them done at once, so a pod that crashes on startup loses its job.

`cma-dispatcher` does this work. It polls the CMA environment's work queue with the environment key and gives each session its own sandbox pod through Kubernetes Agent Sandbox. It then hands that pod the work item's secret payload, which embeds the session-scoped token. The dispatcher acks the work item only after the pod has collected it, which closes the gap in Priya's script.

She deploys one dispatcher per CMA environment per Kubernetes namespace. A second environment served from the same namespace gets a dispatcher of its own.